**I'm new to the Claude API and keep seeing "beta header" next to some features. What does one actually do for me?**

A beta header gives you early access. It lets you use experimental features and new model capabilities before they become part of the standard Claude API. A feature in beta may name a specific header value that it requires.

Async tools in Claude Managed Agents are one example. They let an agent keep working and respond to your messages while its tool calls run, they are in beta on select models, and they require the beta header `managed-agents-2026-04-01`. When a feature lists a required beta header, copy the value exactly, including the date at the end.